**Q: "Chat app" covers both of our Claude products: one streams replies, the other hands back a completed answer after some tool use. Same latency metric for both?**

Usually not, since the users are waiting for different things. For the chat that streams, the wait that usually matters is time to first visible output, meaning how long until the first text or tool call appears after any thinking. For a chat or agent whose user wants the finished result, measure the whole task's time, with every Claude API call and tool run included. These are defaults by kind of application. `/claude-api latency-optimize` states them as assumptions, so you can override one if it doesn't describe how your product is used.